# MCP toolsets in the Claude beta Messages API

An MCP toolset (`BetaMCPToolset`) is one object that configures a whole group of tools from a single MCP server. Its `type` is `"mcp_toolset"`, and its required `mcp_server_name`, a string of 1 to 255 characters, says which server it covers.

Configuration has two layers. `default_config` applies to every tool that the server provides. `configs` is a map, keyed by tool name, that overrides the default for particular tools. The same two optional booleans, `enabled` and `defer_loading`, are available in both layers. The toolset below switches off everything from a server except one tool:

```json
{
  "type": "mcp_toolset",
  "mcp_server_name": "inventory",
  "default_config": {"enabled": false},
  "configs": {
    "lookup_item": {"enabled": true}
  }
}
```

A further optional field, `tools`, pins the server's tool listing. With `tools` present, the MCP server is not asked for its tools before sampling. The toolset consists of exactly the pinned entries, and `default_config` and `configs` are still applied to them. The array is copied from the `mcp_tool_listing` block of an earlier response, which is the content block that records what the server listed.

Every pinned entry is a `BetaMCPToolParam` with three fields:

| Field | Required | Content |
|---|---|---|
| `name` | yes | The name as the MCP server lists it, without a server-name prefix |
| `input_schema` | yes | The server's schema for the tool, verbatim |
| `description` | no | The description as the server lists it |

The toolset also takes an optional `cache_control`.